**A second workspace that the key won't accept**

The first workspace for a gym-membership assistant took the company's AWS key without complaint. The second one, for a new mobile app, fails to attach, and a teammate proposes deleting the policy condition that seems to be in the way.

On Claude Platform on AWS, attaching a customer-managed encryption key (CMEK) fails when the key policy leaves out the workspace. The repair depends on how the policy is written:

- If the key policy lists workspaces, add the new workspace to each list, not only the first one found.
- If it doesn't list workspaces, check that the `aws:SourceArn` condition matches this workspace's ARN.

The teammate's shortcut is off the table: the `aws:SourceArn` condition should not be removed. Once the policy covers the second workspace, the developer can try attaching the key again.